**Incident write-up (training scenario): failed turns, then heavy token traffic**

*System.* A self-hosted Claude Managed Agents server sends model calls to a company-run model gateway. It uses the `oauth_exchange` credential supplier, so it asks a custom HTTP callback for a signed assertion and then exchanges the assertion at an OAuth token endpoint for an access token.

*First symptom.* After the rollout, turns ended with a `session.error` event of type `model_request_failed_error`. The server emits that event when either the callback or the token endpoint fails. The operators searched the server log for `credential supplier failed`, the text on the line that gives the reason, and found that the token endpoint was the failing part.

*First cause.* The endpoint required a client ID and a scope. By default the server sends it nothing except `grant_type` and the assertion. The team added `client_id` and `scope` to the `exchange` block and restarted the servers. The block also accepts `params` and `auth` for endpoints with other requirements.

*Impact on sessions.* None had to be recreated. This kind of failure ends the turn, and the session stays usable.

*Second symptom.* Turns now succeeded, but the identity team saw a token request for every model call.

*Second cause.* The endpoint's reply had no `expires_in`, and the token had no `exp` claim. When both are absent, the server sends the token to the gateway without storing it, so each model call makes it ask for another token.

*Resolution.* The identity team changed the endpoint to include `expires_in` in its reply. An `exp` claim in the token would also have removed the condition, since it applies only when both values are missing.